Lucien writes narrative content for an indie game. When he asks Claude for a story about a character who uncovers a hidden talent, the draft seems to run with an obvious idea, and he wishes some planning had happened before the prose began.

He can request that planning with process steps, which are specific steps in the prompt for Claude to follow before it produces the final piece. For this story, four steps lead up to the writing:

```
Write a short story about a character who discovers a hidden talent.

Follow these steps:
1. Brainstorm three talents that would create dramatic tension
2. Pick the most interesting talent
3. Outline a pivotal scene that reveals the talent
4. Brainstorm supporting character types that could increase the impact
```

With these steps, Claude is directed to weigh three options, choose among them, and plan the key scene and cast first.